**Does Anthropic check my plugin only once, or every time I change it?**

Every time. Anthropic checks each submission to its directory, the catalog of plugins and connectors that people browse inside Claude, before it is listed. A plugin bundle (a plugin folder with skills, commands, agents, hooks and MCP server references, submitted from a GitHub repository) is then checked again with each new version. Two things run on every version: automated validation and a security scan. Passing on the first version does not exempt later ones, so a new release of a listed bundle goes through the same two checks. The plugin pre-submission checklist lists what the validation looks at, so read it before you submit.